**Leaving schema checks to the Claude API**

Compatibility trouble with the Claude Java SDK's built-in schema check, such as an outdated SDK rejecting a structured outputs schema that the API accepts, can be worked around by skipping that check. The schema is still examined, because the API validates it when the request comes in. To skip the local step, add `JsonSchemaLocalValidation.NO` from the `com.anthropic.core` package as the second `outputConfig` argument.

```java
import com.anthropic.core.JsonSchemaLocalValidation;
// ...
StructuredMessageCreateParams<BookList> createParams = MessageCreateParams.builder()
    .model(Model.CLAUDE_OPUS_5_6)
    .maxTokens(2048)
    .outputConfig(BookList.class, JsonSchemaLocalValidation.NO)
    .addUserMessage("List some famous late twentieth century novels.")
    .build();
```